Picking a model for an agent whose tool calls you want to gate means choosing one of these IDs: claude-haiku-4-5-20251001, claude-haiku-5-5, claude-sonnet-4-6, claude-sonnet-5, claude-sonnet-5-5, claude-sonnet-5-6, claude-opus-4-5-20251101, claude-opus-4-6, claude-opus-4-7, claude-opus-4-8, claude-opus-5, claude-opus-5-5, claude-opus-5-6, claude-mythos-preview, claude-mythos-5, claude-mythos-5-1, claude-mythos-5-2, claude-fable-5, claude-fable-5-1 or claude-fable-5-2. Each of them works with permission policies, the settings in the Claude Managed Agents beta that control which agent, MCP, and custom tool calls can run.